Should you build or borrow the code that controls the browser for a Claude agent? Borrow first. With Anthropic's beta browser and computer toolsets for Python and TypeScript, this code is known as the driver, and starting from one that a provider publishes keeps the agent to a few lines. If none of the providers' drivers suits your setup, the fallback is the advanced path of writing your own on a browser automation library, Playwright being one example.